After an afternoon of screening NDAs with Claude Cowork, Yasmin notices she has given the same corrections several times about how her fintech team handles certain clauses. She has begun keeping them in a text file to paste in tomorrow.

The text file isn't needed. A plugin skill, such as `/review` in the Commercial Legal plugin, is a starting point that Yasmin can customize with her own practices and expertise. She can also save what she has done as a skill of her own. Either route begins with a request in the same task:

```
Make what we've done in this task so far into a skill, or edit the /review skill with my feedback.
```

It takes a few minutes of conversation, and the skill runs with her team's standards from then on.